**Trying an edited copy of the SDK in your own app**

An engineer at a logistics company maintains a C# service that calls the Claude API. She has changed a few lines in her local copy of the client library and wants to see how her service behaves with that copy instead of the published package.

The Anthropic SDK for C# can be used straight from source. CONTRIBUTING.md in the GitHub repository anthropics/anthropic-sdk-csharp says to add the local version to another project using a directory reference:

```sh
$ dotnet add reference /path/to/sdk/src/Anthropic
```

Here `/path/to/sdk` is a placeholder for wherever the repository sits on her machine, and `src/Anthropic` is the directory inside it that the reference points to. She substitutes her own path and runs the command for her service's project, which then uses the local library.